**Q: Do I have to register every Slack channel through the API before Claude Tag knows about it?**

You don't. Calling the API is one of three ways that a channel gets set up, which means that Claude Tag holds a settings record for it:

- A person sets the channel up in claude.ai.
- Claude is used in the channel for the first time. This usually happens when a person adds Claude to the channel in Slack.
- You call Set Up Slack Channel in the Claude Tag API (beta, Claude Enterprise organizations only).

If you take the API route, have Slack's identifiers ready: the endpoint requires Slack's own workspace ID and channel ID. Expect the API's lists to include channels that arrived by the other two routes.